Otto Travel, a business travel plugin in the Claude marketplace, covers a booking from the first search through later changes, according to its listing. The listing names four things that Otto does: it searches, it compares, it completes the booking in the conversation, and it handles the changes when plans shift. The booking step itself is described as happening inside the chat with Claude.